**Q: PrivateLink + Claude Platform on AWS. Service name? Which region?**

Create an interface VPC endpoint, the AWS resource that connects your VPC to the Claude Platform on AWS endpoint through AWS PrivateLink. Put it in the AWS region of your workspace. The endpoint service name follows this pattern:

```text
com.amazonaws.{region}.aws-external-anthropic
```

A workspace in `us-east-2`, for instance, calls for:

```text
com.amazonaws.us-east-2.aws-external-anthropic
```

Don't paste the base URL hostname, `aws-external-anthropic.{region}.api.aws`, into that field, because it is a different string. The AWS guide "Access an AWS service using an interface VPC endpoint" walks through the creation steps.